`/legal-builder-hub:related-skills-surfacer` is the recommendation command of the legal-builder-hub plugin in anthropics/claude-for-legal. It surfaces skills worth trying based on the user's recent activity in their other plugins, and it nudges the user when they are doing something the community has a skill for. The nudges are optional: the plugin's `cold-start-interview` skill has Claude ask whether the user wants them on or off.